**Our fault or Anthropic's? Sorting Inference hooks errors**

*I'm new to this page. An entry says `relay_error`. Do I need to wake up our server team?*

Probably not. Each **Recent errors** entry in Inference hooks (Claude Enterprise) carries a time, an error type and a category. `relay_error`, which appears with `DlpWebhookRelayError`, means something failed inside Anthropic's systems. Your AI security server, the endpoint that returns verdicts, usually wasn't contacted, and the failure doesn't count toward the circuit breaker that stops enforcement. The other category, `webhook_error`, points to your endpoint or the connection to it.

Copy down what you need soon: only the 10 most recent failures are kept, and the list clears an hour after the last one. Entries never contain request content or your endpoint URL.